At a small arts education charity, program coordinator Beatriz has uploaded the code of ethics and the employee handbook to Claude and is about to ask for rules on staff use of AI. She wonders whether the draft will reflect only her own files, or whether it can also draw on what the wider nonprofit world recommends.

Enabling web search in Claude addresses that. It helps Claude gather relevant context about nonprofit AI governance best practices, common policy frameworks and sector-specific considerations before drafting the customized policy. For this task web search counts as optional context, while uploading the organization's existing policies is the required context. Beatriz makes sure web search is enabled before she sends the prompt, so Claude can combine the charity's own commitments and language with outside material on how nonprofits govern AI.